The build system of the email-agent demo in anthropics/claude-agent-sdk-demos, as released in version 1.0.0 on 2025-08-01, had three components. One was a TypeScript configuration, matching the language in which the demo was implemented. Another was the setup of the Jest testing framework. An npm package configuration completed the list.